# Design note: two Claude Code sandbox keys with user or managed scope

An administrator who deploys managed settings, the settings an organization distributes for Claude Code, should know two Boolean keys that loosen the sandbox. Both default to `false`, and both have user or managed scope.

## `sandbox.filesystem.disabled`

A value of `true` keeps network isolation but skips filesystem isolation, so sandboxed commands can read and write the host filesystem without restriction. Some filesystem limits remain while `CLAUDE_CODE_SUBPROCESS_ENV_SCRUB` is `1`.

With the key in effect, Claude Code no longer enforces `denyRead`, `denyWrite`, or `ask` entries, the locations hidden by default, or `credentials.files` deny entries, including `mask` entries that fell back to denying. Applied `mask` entries and `credentials.envVars` entries continue to work.

Managed settings can lock the key. Claude Code ignores a `true` from user settings or `--settings` if managed settings do any one of these:

1. Set `sandbox.filesystem.disabled` to `false`.
2. Set some other `sandbox.filesystem` key.
3. List a `sandbox.credentials.files` entry with `"mode": "deny"`.
4. Set `sandbox.credentials.preset` to `"standard"`.

A policy made only of valid `mask` entries, `envVars` entries, and `Read` or `Edit` deny rules leaves it unlocked.

## `sandbox.allowAppleEvents`

On macOS, `open`, `osascript`, and tools that open URLs in a browser depend on Apple Events and fail with error `-600` while this key is off. Turning it on lets sandboxed commands start other applications unsandboxed without a user prompt. It also lets them send AppleScript commands to running apps such as Terminal, subject to the macOS per-app automation-consent prompt (TCC).

When a single tool needs Apple Events, a pattern such as `open *` in `excludedCommands` runs it outside the sandbox instead. That excluded `open` can launch any app or file, even one written by Claude.